**Q: How does the Accounting Email Listener in claude-agent-sdk-demos decide that an email is about finance? Can I teach it our own terms?**

It matches keywords. The Python script in the email-agent demo looks for financial terms such as invoice, receipt, payment, bill, expense, budget, tax, payroll, financial statement, reimbursement, purchase order and audit, plus many others. Emails that match receive the 'finance' label in Gmail.

To extend detection, open `accounting_email_listener.py` and put your terms in the `ACCOUNTING_KEYWORDS` list:

```python
ACCOUNTING_KEYWORDS = [
    'invoice', 'receipt', 'payment',
    'your_custom_keyword_here',
    # ...
]
```

Replace `'your_custom_keyword_here'` with the word you want the listener to catch.